# Code Review: A Rust Managed Agents Loop That Misses Events and Exits Early

The submitted code drives a Claude Managed Agents session (beta) with the Rust SDK. `events` is `client.beta().sessions().events()`, `send` is a closure around `events.send`, `Event` aliases `BetaManagedAgentsStreamSessionEvents`, and `UserEvent` aliases `BetaManagedAgentsEventParams`.

```rust
send(UserEvent::user_message("List the files")).await?;
let mut stream = events.stream(&session.id).await?;
while let Some(event) = stream.try_next().await? {
    match event {
        Event::SessionError(_) => break,
        Event::SessionStatusIdle(_) => break,
        _ => {}
    }
}
```

**Ordering.** The first two lines are backwards. A stream carries nothing from before it was opened, so anything emitted in the gap is missing from it.

**Errors.** `SessionError` should be logged and the loop should continue. If the session does give up, an idle or terminated event comes afterward.

**Idle handling.** Leaving on every idle event is too broad. Check `idle.stop_reason.kind()` and stay in the loop when it equals `"requires_action"`.

**Termination.** No arm covers `SessionStatusTerminated`, which should always end the loop.

**Lost information.** The idle event's optional `stop_details` reports an early stop, such as a refusal, and this code discards it.

Here is the corrected version of those parts:

```rust
let mut stream = events.stream(&session.id).await?;
send(UserEvent::user_message("List the files")).await?;
while let Some(event) = stream.try_next().await? {
    match event {
        Event::SessionError(event) => eprintln!("Session error: {:?}", event.error),
        Event::SessionStatusIdle(idle) => {
            if let Some(details) = &idle.stop_details {
                eprintln!("Stopped early: {}", details.kind());
            }
            if idle.stop_reason.kind() != "requires_action" {
                break;
            }
        }
        Event::SessionStatusTerminated(_) => break,
        _ => {}
    }
}
```